**One list updated, or all of them?**

*Our CMEK policy restricts by compartment ID and by workspace ARN. For a second workspace, I figured adding the compartment ID would be enough.*

It isn't. With customer-managed encryption keys (CMEK) on Claude Platform on AWS, add the new workspace to every list the AWS KMS key policy has before you attach the key. Its compartment ID goes in the `StringEquals` entry, and its full workspace ARN goes in each `aws:SourceArn` array:

```json
"Condition": {
  "StringEquals": {
    "kms:EncryptionContext:anthropic:compartment_uuid": [
      "<EXISTING_COMPARTMENT_UUID>",
      "<NEW_COMPARTMENT_UUID>"
    ]
  },
  "ArnLike": {
    "aws:SourceArn": [
      "arn:aws:aws-external-anthropic:<REGION>:<AWS_ACCOUNT_ID>:workspace/<EXISTING_WORKSPACE_ID>",
      "arn:aws:aws-external-anthropic:<REGION>:<AWS_ACCOUNT_ID>:workspace/<NEW_WORKSPACE_ID>"
    ]
  }
}
```

Update the array in the `kms:DescribeKey` statement too. The ARN ends with the workspace ID, which starts with `wrkspc_`, not the compartment ID. Keep every workspace the key is already attached to in each list.